A rating of one's own creative work can be hard to justify because of the work itself or because of one's honesty about it. Claude Academy's AI Fluency for Creative Work course asks learners to say which applied to their hardest rating, and to name the dimension (Expression, Connection or Distinctiveness) whose unnoticed change would hurt most. These two prompts make up the reflection in the Creative Value Lens lesson.